Loading skills automatically from GitHub, pinning the inference location, setting session budgets and using the advisor tool were grouped into one update of Anthropic's Go client library on 2026-08-06. The same update covered tool changes in the middle of a conversation, a beta identified as `mid-conversation-tool-changes-2026-07-01`. The version that carried all of these was `anthropic-sdk-go` 1.62.0.